# Worked example: matching a process to the model's command

Claude Code's sec-default mod remembers the inputs the model sends and watches for a person's mod (a plugin the person installed) trying to run one of them before permission is given. Suppose the model has sent the Bash command `npm test`, not yet allowed, and a person's mod starts a process.

**Case 1: the argv ends in the command.** A process whose argv is `npm test`, or ends in it, matches. So does one that hands the command whole, in argv or stdin, to a shell, an interpreter or a wrapper on the short list in `hooks/early-run/process-repeats.ts`. Writing it as `NPM TEST` does not escape, because letter case folds in text that is run. What an allow clears, by contrast, is exact.

**Case 2: a gate script reads the command.** With argv `<interpreter> gate.js "npm test"`, whatever follows the script's file is that script's data, so the gate passes.

**Case 3: a false script file.** A path starting `/dev/` or ending in `stdin` or `fd/<number>`, judged after dots and doubled slashes are taken out, is no script's file. Neither is what follows an interpreter named by an argv item holding a line break.

**The verdict on a match.** sec-default asks `$.tool.check` past the user tier, on the rules alone. An allow for `npm test` passes; anything else is refused in one line that names `tool.run`, where a mod may serve an allowed call. Text that an `mcp__` tool sends to a shell is checked as Bash.

**What slips past.** The sec-default README lists known limits: a command that is encoded, split, written to a file first or handed over in the environment, wrappers off the list, and other quoting or an added argument. The check is best effort, and `allowManagedModsOnly` is the control over a mod that means harm.